Cropping screenshots had become a chore for Wen, a market researcher who kept grabbing Claude's charts off her screen for a slide deck. Her developer colleague wanted the underlying code as well.

Claude has built-in ways to save an inline visual, the diagram or chart that it draws inside a chat answer. Wen hovers over the visual, and options appear in the corner:

- **Copy as image** takes a snapshot for notes or slides. It is the right choice most of the time.
- **Download as SVG** or **Download as HTML** provides the source code.

Wen uses Copy as image for her deck and one of the downloads for her colleague. To reopen the interactive version later or share it, she asks Claude to turn it into an artifact. Inline visuals work on claude.ai web and the desktop apps, on all plans while in beta, but not yet on mobile.